**Briefing: what the legal-clinic plugin's CLAUDE.md holds after setup**

When a supervising professor finishes the `cold-start-interview` skill of the legal-clinic plugin in anthropics/claude-for-legal, the skill writes a practice profile, the clinic context that other skills read, to CLAUDE.md. Its six key sections are:

- **Clinic profile:** name, school, practice areas, jurisdiction, student count.
- **Supervision style:** the chosen model and any flag triggers.
- **Practice-area templates:** intake and document templates per area.
- **Jurisdiction:** state, courts, local rules ingested.
- **Semester:** when students turn over, so `/ramp` (student onboarding) knows when it will be needed and `/semester-handoff` knows when it will be triggered.
- **Handbook path:** where the ingested handbook lives, for `/ramp` to read.

A `> LIMITED DATA` note goes at the top, under the written-on date, if fewer than 10 materials were shared. It warns that downstream skills will operate with thinner outputs: `/ramp` covers commands but not clinic-specific procedures, `/draft` uses state defaults instead of local formatting, and `/client-letter` uses generic templates. It advises re-running `/legal-clinic:cold-start-interview --redo` after collecting more exemplars.

The skill also writes this block into the plugin config, setting four fixed safeguards for every skill's output:

```markdown
## Output safeguards (applied by every skill)

Every output includes:
- **AI-assisted label:** "[AI-ASSISTED DRAFT — requires student analysis and attorney review]"
- **Confidence indicators:** Where the skill is uncertain, it says so explicitly
- **Verification prompts:** Specific things the student should fact-check before relying on the output
- **Ethical reminders calibrated to task:** e.g., /draft outputs remind about ABA Formal Op. 512 supervision requirements

These are not optional and not configurable. They're the baseline.
```